The team behind a property-management tool is building an agent on Claude Managed Agents with Claude Sonnet 5.5. Tenants send it everything from "what day is trash pickup?" to tangled disputes about prorated rent. One developer has sketched a classifier that labels each message easy or hard, intending to flip a reasoning switch on the agent for the hard ones.

Managed Agents already runs this agent with adaptive thinking, the mode in which Claude determines whether to think and how much. That decision is the one the classifier was meant to make. The switch would also have nothing to connect to, since Managed Agents sets the thinking configuration and an agent has no `thinking` field.

Adaptive thinking is what Managed Agents uses on every model except Claude 4.5 models, where it uses extended thinking with a fixed token budget. Keeping the agent on Claude Sonnet 5.5 is enough to get the adaptive mode.